An IT administrator at a logistics company keeps the firm's infrastructure in Terraform and wants to read, from the same configuration, how Claude is set up in one of the company's Slack workspaces. The Anthropic Terraform provider, which is in public beta, has a data source for this called `anthropic_beta_claude_tag_slack_workspace`. It represents a Slack workspace that the organization has connected, either itself or through its Slack Enterprise Grid.

The data source gives two views. By default it returns the settings the workspace stores. With `include_inherited`, it returns the settings that apply in the workspace. To see the stored settings, the administrator looks the workspace up and leaves `include_inherited` out:

```hcl
data "anthropic_beta_claude_tag_slack_workspace" "main" {
  find_one_by = {
    slack_workspace_id = "T0123ABCD"
  }
}
```